**How do I keep our TLS-inspecting proxy from decrypting Claude Enterprise MCP tunnel traffic without punching a hole for the whole company?**

Choose the option that exempts the tunnel client, the component (`tunnel-client`) that holds the stack's long-lived runtime connections to Anthropic. Have your network team exclude `elm.relay.anthropic.com` and `maple.relay.anthropic.com` from interception on the forward proxy. Scope matters here: apply the exemption only to the egress addresses of the tunnel stack. With that limit, inspection and Tenant Restrictions, the network-level access control feature, still cover your other machines. The alternative for a TLS-intercepting forward proxy is to inspect all connections, which comes with its own list of proxy settings for those two hostnames.